**Default timeout in the Anthropic Java SDK**

The default timeout of the Anthropic Java SDK for non-streaming requests to the Claude API is 10 minutes. It applies when the developer has set no timeout of their own. A different value can be supplied for one request through `RequestOptions`, or for all method calls through the `timeout` method of the client builder. Streams that have started have a separate limit of 5 minutes with no data.